Before launching an agent that files shipping manifests in a desktop program, a freight company's lead engineer makes a checklist. She wants to know which safeguards the library handles and which her team must build.

The computer toolset, in beta in the Claude Python and TypeScript SDKs, has five safety steps to take before a driver runs against anything but a throwaway machine. The driver is the team's class that operates the desktop. The SDK applies just one step: gating actions that have real effects, through the `confirm` callable the team passes.

Four steps remain with the driver and the deployment:

- Isolate the desktop in a dedicated, minimal-privilege container or VM for each session.
- Keep terminals, run dialogs, and launchers off it unless the task needs one.
- Refuse input the desktop shouldn't honor by raising `ToolError`.
- Treat everything on the screen as untrusted.